**What `fromEnv()` does for tracing on `AnthropicOkHttpClient`**

`AnthropicOkHttpClient` can be created with `fromEnv()` in two forms, as a static call or as a step on the builder. Only an Anthropic Java SDK client built with `fromEnv()` reads the OpenTelemetry environment variables, the ones that configure SDK tracing. A builder chain without that step does not read them.

```java
var client = AnthropicOkHttpClient.fromEnv();
var built = AnthropicOkHttpClient.builder().fromEnv().build();
```

System properties such as `anthropic.openTelemetry` take precedence over the environment.